`--no-browser` changes how `ant auth login`, the OAuth sign-in of Claude's `ant` CLI, gets you to the Claude Console. With the flag, the CLI prints the authorize URL in the terminal, and you finish by pasting the returned code back into that terminal.

```bash
ant auth login --no-browser
```

The flag is for a remote host or any other environment that has no local browser.